With three days of GPU time left, a protein engineer cannot run every check on her designed binders. She wants to know where to begin, and what to do when she adds a second structure predictor midway.

The binder-gauntlet skill in the anthropics/life-sciences repository gives an order of work for when time is short, and it puts controls (check A3) first. It also runs them through each new protocol as that protocol is introduced, so the second predictor gets them too. Positive controls are a natural partner or known binder taken from a deposited complex, if one exists. Negative controls are composition-preserving scrambles, a well-folded unrelated protein of similar size, and a decoy target. All go through the identical protocol, and their score distributions show where each design falls. A design that scores with the negatives fails this check.